**Q: Planning next year's roadmap. How long can we count on Claude Haiku 4.5, and what replaces it?**

The commitment is that Claude Haiku 4.5 retires not sooner than October 15, 2026. That is one year after its release on October 15, 2025. Read the date as the earliest possible retirement rather than a scheduled shutdown day.

Its lifecycle status is Active (legacy): you can still call the model, but it is no longer the current one in the Haiku line. Claude Haiku 5.5 now holds that place, and Anthropic suggests that developers consider migrating to it. A roadmap item for moving from Claude Haiku 4.5 to Claude Haiku 5.5 is therefore reasonable, and a migration guide describes what changes.